A grants manager fears that widening the applicant pool will mean each application gets a shallower look. Brian Impact Foundation's experience, as told in Anthropic's case study, ran the other way. Claude accelerated the foundation's process for reviewing fellowship applications, which let the team study every applicant deeply and select fellows on the most thorough review possible. Project director Soomin Syd Kim gave the measure: "We tripled the number of reviews for each candidate." The case study reports this as 3x more reviews per candidate, alongside a hundredfold rise in the number of candidates the foundation reviewed.